**Q: I'm embedding Zoom in my app with the Meeting SDK, and a client now wants webinars too. Is the Meeting SDK strictly for meetings, so I'd need something else?**

No. The Zoom Meeting SDK can join webinars, not just meetings. That is the opening point of the webinars reference in the `meeting-sdk` skill of the Zoom plugin for Claude, which lives under `partner-built/zoom-plugin` in Anthropic's knowledge-work-plugins GitHub repository. The file, `skills/meeting-sdk/references/webinars.md`, is about embedding webinar experiences with the Meeting SDK and covers webinar-specific features and considerations. Among them are joining on Web, iOS and Android, registration tokens, telling attendees from panelists, Q&A, raising a hand, and promoting or demoting attendees.